Claude for Microsoft 365 is the add-in for Excel, Word, and PowerPoint. Despite the similar name, it is a different product from the Microsoft 365 connector in Claude for Government, which gives Claude Desktop access to an agency's Outlook mail, calendar, OneDrive and SharePoint files, and Teams chats. The add-in has a setup of its own, apart from the connector's setup steps.